Claude's latest models have a communication style that is more concise and natural than that of previous Claude models. Three traits describe it. They are more direct and grounded, giving progress reports based on facts instead of self-celebratory updates. They are more conversational, sounding slightly more fluent and colloquial and less machine-like. They are also less verbose, and might leave out detailed summaries for efficiency unless prompted. Some individual models, such as Claude Opus 5, depart from these defaults.